An office manager at a service company has to sign off on purchases and wants to see where each quantity came from. The inventory-planner skill in Anthropic's small-business plugin has every reorder line show its work. Its example lists item and SKU, both velocities (units sold per day over 28 and 7 days), stock on hand and inbound, days of cover, lead time plus buffer, status, sizing rate, target, rounded order quantity and cost:

```
Merv 11 filter, 20x25x1        SKU FLT-2025
  Velocity      4.1/day (28d), 5.8/day (7d) — running hot
  On hand       38 units, none inbound
  Runs out      6.6 days of cover on the 5.8 rate (38 ÷ 5.8)
  Lead time     3 days (Ferguson) + 7-day buffer
  Status        ORDER NOW
  Sized on      4.1/day, the 28-day rate — the 7-day spike is one week old
  Target        258 units — 63 days (60 + 3 lead) × 4.1
  Order         240 units (258 − 38 on hand = 220, rounded up to 6 cases of 40)
  Cost          USD 888 at USD 3.70/unit
```

Each figure can be traced, so the manager can approve without redoing the arithmetic.